An online tutoring company wants retained Claude prompts and responses from its school customers kept in its own Cloud Storage bucket. An engineer plans to reuse the live production project and an Anthropic organization created through Google Cloud Marketplace.

The right feature is Enterprise Frontier Safeguards (EFS) on Claude models on Google Cloud (Google managed), in beta (Preview), but neither of those two resources qualifies. The Anthropic organization must be on the Claude Console, created as a company and not through Google Cloud Marketplace. The person doing the setup needs the Organization Admin role in it.

The Google Cloud project must carry no production traffic and serve only end customers with EFS, which here are the schools. The engineer needs the Owner role on that project. The existing production project therefore stays out of the setup.